**Anthropic TypeScript SDK: the version 1 migration guide**

The migration guide for the Anthropic TypeScript SDK is what a developer follows when upgrading to version 1 of the SDK. It is published in the Claude API docs. The SDK's repository, `anthropics/anthropic-sdk-typescript`, has a short migration page of its own, but that page lists no upgrade steps. It only sends the reader on to the guide in the Claude API docs.